Caffeine is presented in its Claude marketplace listing as "a no-code way to create custom software on demand, for you or your AI agent." The workflow has two parts. An app can be created in one message, and it can then be refined just by chatting. Claude and Caffeine do the building from the user's plain-language description.